**Claude keeps getting my job title wrong because it remembered an old one. Where do I fix that?**

Open Settings > Your Claude and select "Manage" next to Your memory, or go to Settings > Memory in the older Settings layout. Under Topics you'll find everything Claude remembers. Select the topic to read it, then correct it with the edit icon or remove it with "Delete". The fix carries into every conversation from that point on.

You can also skip Settings and make the correction in a chat by telling Claude what to remember, change or forget. An update made that way takes effect in your next conversation.